An office administrator gets a message from a colleague: "My partner's Claude shows a summary of her month. Mine has nothing like it in Settings. Can you enable it?" The company uses a Team plan.

The colleague means Reflect, Claude's monthly recap, and the plan explains its absence. The recap is available on Free, Pro, Max and Ultra plans, and it isn't available on Team or Enterprise plans.

An eligible plan doesn't guarantee it either. The monthly recap is rolling out gradually and isn't on every account yet, so two people on the same plan may not both see it. Someone in that position can check back later. The recap also appears only when memory is on. On the web and Claude Desktop, in the updated Settings layout, it sits under **Settings > Wellbeing**.